A customer support lead keeps hearing the same complaint: the AI assistant his team uses can draft a reply, but it cannot touch the systems where the actual work happens. He wants his staff and their agents to act inside those systems, through access the company has signed off on.

Runlayer's Skills and Connectors feature is aimed at that gap. Runlayer, an AI security and enablement platform powered by Claude, gives employees and agents approved access to a catalog of skills and more than 200 MCPs, the connections through which agents reach other systems. The purpose, as Runlayer states it, is for people and agents to take on real work in the business systems they already use. His team draws from the approved catalog instead of each person connecting tools on their own.